**Creating a Claude external key from AWS KMS: what goes in the request, and can I use an alias ARN?**

In the body of `POST /v1/organizations/external_keys`, the `provider_config` object needs `type: "aws"` and `kms_arn`. The `kms_arn` value is the full ARN of the AWS KMS key, at most 2048 characters long.

```json
{
  "provider_config": {
    "type": "aws",
    "kms_arn": "arn:aws:kms:us-east-1:111122223333:key/abcd1234-5678-90ab-cdef-000011112222"
  }
}
```

Two extra rules apply on Claude Platform on AWS. Alias ARNs are rejected there, so pass the key's own ARN. Your organization's own key must also be a single-Region key on that platform.